The Org reports menu item in Claude Academy is visible to everyone who is signed in, but seeing it doesn't mean the report will open. Access goes to the Claude organization's Primary owner, Owners, and Admins, and to members whose custom role includes the Analytics permission. Members without access get a message saying that Org reports aren't available for their account.